**Tab and "More actions" in a Claude Docs table**

"More actions" is the button on a Claude Docs table that holds a menu for commenting on, reacting to, or deleting the table. From a cell with nothing selected, Cmd+F6 (Ctrl+F6 on Windows) moves to the button, and Return (Enter on Windows) opens its menu. Tab has a special job in the table's last cell: it adds a row. Cmd+Z, or Ctrl+Z on Windows, removes that row again.